**`CLAUDE_CODE_MAX_SUBAGENT_SPAWN_DEPTH` (Claude Agent SDK)**

`CLAUDE_CODE_MAX_SUBAGENT_SPAWN_DEPTH` is an environment variable that limits how deeply subagents, the agent instances spawned for subtasks, can nest. Its default is `3` layers below the main agent. Claude Code stops a subagent at the bottom layer from using the Agent tool to spawn others. A value of `"1"` therefore stops subagents from using the Agent tool to spawn more. This holds for TypeScript SDK v0.3.219 and Python SDK v0.2.127 and later, and earlier releases may differ.

```python
from claude_agent_sdk import ClaudeAgentOptions

options = ClaudeAgentOptions(env={"CLAUDE_CODE_MAX_SUBAGENT_SPAWN_DEPTH": "1"})
```